Someone who already has the address of a blog post or article and wants to discuss it can give that URL to Claude in a chat. Provided "Web search" is toggled on and the model supports it (Sonnet 5.5 and Fable 5.1 are examples), Claude retrieves the page itself and analyzes its full content. This capability is called web fetch. Free-account users should note that a lengthy page is loaded whole into Claude's context window and can use up much of their limit.